**`ServiceAccount` object in the Archive Service Account response**

The `ServiceAccount` object represents a named non-human identity in an organization. The example HTTP 200 response of the Claude API's Archive Service Account endpoint shows it with eleven fields:

```json
{
  "id": "svac_01SDCCSbTxrXDpWc1phhtcfK",
  "archived_at": "2019-12-27T18:11:19.117Z",
  "archived_by_actor_id": "archived_by_actor_id",
  "created_at": "2024-10-30T23:58:27.427722Z",
  "created_by_actor_id": "created_by_actor_id",
  "description": "description",
  "name": "ci-deploy-bot",
  "organization_role": "admin",
  "type": "service_account",
  "updated_at": "2024-10-30T23:58:27.427722Z",
  "updated_by_actor_id": "updated_by_actor_id"
}
```

The `type` field reads `service_account`, while values such as `ci-deploy-bot` for `name` and `admin` for `organization_role` are examples.